A freelance developer asked Claude to end his interactive Claude Code session and confirmed. Minutes later he types a new question and gets this back:

```
Claude ended this conversation. Start a new session (or /clear) to continue.
```

Claude closed the session with the EndConversation tool, and an interactive session locks once that happens. New prompts and most slash commands return the same message.

Five commands still run in a locked session: `/clear`, `/resume`, `/help`, `/exit`, and `/feedback`. To keep working, he follows the message's own suggestion and either runs `/clear` or starts a new session, then asks his question there.